# Worked example: a timer that outlasts the prompt cache

A Claude Code mod, written in JavaScript, asks a model for a short summary every ten minutes. A hook can't do the waiting itself, because it runs for a single event and has a time limit on its own execution. Work that outlives an event belongs on a timer started in `session.start`.

`$.clock.every` stands in for `setInterval`, and `$.clock.after` for `setTimeout`, but the delay in milliseconds is the first argument. `RULES` and `latestInput` below are the mod's own, and the array form of `prompt` needs Claude Code v2.1.292 or later.

```javascript
on('session.start', async ($, e, next) => {
  $.clock.every(600_000, async () => {
    const r = await $.model.complete({
      model: 'haiku',
      prompt: [{ text: RULES, cache: true }, { text: latestInput() }],
    })
    if (r.isAnswered) {
      $.ui.log('wrote ' + r.usage.cache_creation_input_tokens +
        ', read ' + r.usage.cache_read_input_tokens)
    }
  })
  return next(e)
})
```

The `cache: true` block sets a breakpoint, so the prefix up to the end of `RULES` can be cached. The logged numbers are the tokens written to the cache and the tokens read from it. With caching working, the first call writes and later calls inside the TTL, the lifetime of a cache entry, read.

Suppose the log shows a write on every run and never a read. That pattern means a prefix that differs between calls or calls spaced further apart than the TTL. Here `RULES` is constant, so spacing is the suspect: a cache entry lasts five minutes after its last use, and the timer fires every ten. Shorten the interval, or have the user set `subagentPromptCacheTtl` to `1h`, since the call itself can't choose the TTL.

To stop the job, keep the timer that `$.clock.every` returns and call its `cancel()` method. For a timestamp in milliseconds, use `await $.clock.now()`.